**How to fill in the Critical Analysis page of a Problem Ideation Document**

The Intuition Pumps for Scientific Problem Ideation skill is the reference file `01-intuition-pumps.md` within the scientific-problem-selection skill of Anthropic's bio-research plugin. It directs Claude to close its work with a scientist by writing a Problem Ideation Document of 2 pages. The first page describes the Core Idea. The second, the Critical Analysis, has six parts, which can be completed in this order.

1. Under Fixed vs. Floating Parameters, separate what must stay constant (fixed) from what can adapt (floating).
2. Under Key Assumptions & Risk Assessment, write two lists, one of biological assumptions and one of technical assumptions. Each carries a risk level from 1 to 5.
3. Under Traps Avoided, state which pitfalls were navigated around. The skill names five common traps, among them The Truffle Hound and Jumping on the First Idea.
4. Under Alternative Approaches, give a Plan B and a Plan C.
5. Under Literature Context, cite 3-5 key papers that inform or relate to the work, rate the degree of competition as low, medium or high, and state the user's edge or advantage.
6. Under Next Steps, list the first 3 concrete experiments or analyses.

Earlier phases of the skill supply much of this material. Phase 3 covers the traps, Phase 4 has Claude use PubMed to determine the degree of competition, and Phase 5 covers parameters, assumptions and alternative paths.